In a load-balanced Model Context Protocol (MCP) deployment, a tool call could land on server A while the client's answer to A's elicitation request, which asked for more information, landed on server B. Operators had two main fixes: storage shared by every instance, or a stateful load balancer. This pair of workarounds is laid out in SEP-2322 (Multi Round-Trip Requests, Standards Track, created 2026-02-03). Because that Final proposal records the design as accepted and omits later protocol changes, authoritative requirements come from the current specification and its changelog.